**Limiting run time with Claude Code Action v1.0**

A time limit for a Claude Code Action v1.0 run is set on the GitHub Actions job rather than on the action's inputs. The job takes `timeout-minutes: 30`, for example, using the key that GitHub Actions itself provides. This job-level setting takes the place of the v0.x input shown here, which the migration guide lists as deprecated under the name `timeout_minutes`:

```yaml
- uses: anthropics/claude-code-action@beta
  with:
    timeout_minutes: 30
    anthropic_api_key: ${{ secrets.ANTHROPIC_API_KEY }}
```